A video-conferencing startup routes sales email through a PHP script that asks Claude whether the sender wants a demo, then compares the answer against "yes", "Yes." and "true". The list of variants keeps growing.

Structured outputs on the Claude API replaces it by making the response follow a JSON schema with typed fields. Sent to `claude-opus-5-6` through the Claude PHP SDK, this schema requires three strings and a boolean:

```php
outputConfig: OutputConfig::with(format: JSONOutputFormat::with(schema: [
    'type' => 'object',
    'properties' => [
        'name' => ['type' => 'string'],
        'email' => ['type' => 'string'],
        'plan_interest' => ['type' => 'string'],
        'demo_requested' => ['type' => 'boolean'],
    ],
    'required' => ['name', 'email', 'plan_interest', 'demo_requested'],
    'additionalProperties' => false,
])),
```

Take an email saying that John Smith (john@example.com) is interested in the Enterprise plan and wants to schedule a demo next Tuesday at 2pm. Claude Opus 5.6 returns "John Smith", "john@example.com", "Enterprise" and `true`. After `json_decode()`, `var_dump` shows `demo_requested` as `bool(true)`, a real boolean that the script can test directly.